A buyer reviewing supplier bids sees the provisional recommendation first, with its bid, reason, main tradeoff and all requirements still open ahead of an award. A question about the next step follows. After that come the table for each quantity break, including a Readiness column, and the unsent draft emails to suppliers. Last is supporting detail that may be collapsed but not removed: readiness evidence per prerequisite, figures block and calculations, bid records summary and sources. This is the layout of the bid comparison page in the supplier-quote-request skill of Claude for Manufacturing.